Sprint planning at a dog-walking marketplace has stalled on who should own the task of tracing Claude requests: the application developers or the person who administers the company's Claude organization.

The answer depends on which of Claude Platform's two kinds of OpenTelemetry tracing they choose, because the setup differs. SDK tracing involves running an install command specific to the programming language and setting up a tracer provider, which is work in the app's code. API tracing involves adding a destination, either through the Admin API or in the Console, which is closer to the administrator's duties.

The steps for the first are at `https://platform.claude.com/docs/en/manage-claude/opentelemetry/sdk.md`, and those for the second are at `https://platform.claude.com/docs/en/manage-claude/opentelemetry/api.md`. To compare what each kind covers, the team can read `https://platform.claude.com/docs/en/manage-claude/opentelemetry.md`.